**Q: We keep our plugins on GitLab, several subgroups deep. Last I checked, Claude Code plugin marketplaces handled a plain repo URL only for GitHub. Still true?**

That's out of date. Claude Code 2.1.232 (August 13, 2026) added GitLab support to plugin marketplaces, the sources from which Claude Code installs plugins. From that release, a bare `gitlab.com` repository URL clones the same way a `github.com` URL does, and URLs with nested subgroups are covered, so your layout works.

The error help changed along with it. When a clone fails on authentication, the hint began naming the git host you actually use.